**Rystad Energy - Ask Data: what the plugin is and how it reaches the data**

Rystad Energy - Ask Data is a plugin listed in the Claude marketplace. Its listing summarizes the purpose in one sentence: "Connect to Rystad Energy databases and extract data intelligence across all energy markets."

The plugin links Claude to Rystad Energy's data cubes, the company's proprietary datasets. UCube and PowerCube are two examples, and the connection also covers other product cubes. A user writes an analytical question in plain language, and numbers from those datasets arrive directly in the Claude conversation.

Two of the plugin's functions concern getting at the data. The first is discovery: Ask Data works out which of the Rystad cubes included in the user's subscription can answer a given question. The second is retrieval: Ask Data queries a cube for a specific question and hands back the figures. Each set of figures comes with three kinds of context, namely the dimensions, the units and the filters that the query used.

The plugin provides two tools:

- `cube_search`
- `get_cube_data`

Both the search for a suitable cube and the query itself are tied to the user's subscription with Rystad. The cubes that Ask Data considers are the ones in that subscription, and the queries it runs are against subscribed data.